**SDK workers and memory stores in self-hosted sandboxes**

The SDK workers for Python, TypeScript, and Go handled memory stores for Claude Managed Agents sessions running in a self-hosted sandbox, a pairing that became possible on August 19, 2026. For every store attached to the session, the worker downloaded it into the sandbox at the store's `mount_path`. The worker also synced the changes that the agent made back to the store.